An IT administrator named Tomás has an Admin API key that he uses in his scripts. He tries it on a request to change what an automation account may do in a workspace, and the key is not accepted.

The Claude API's Update Service Account Workspace Member endpoint (`POST /v1/organizations/workspaces/{workspace_id}/service_accounts/{service_account_id}`) does not take Admin API keys. It requires an OAuth access token with the `org:admin` scope. Two routes lead to such a token. The first is this login command:

```bash
ant auth login --scope org:admin
```

The second is a workload identity federation (WIF) rule. Once Tomás holds a token with `org:admin` from either route, he sends it in the `Authorization: Bearer` header in place of the Admin API key.